Three engineers at a logistics startup use Claude Code in different ways. One lives in the terminal, one works inside VS Code, and the third prefers the desktop app. Their lead wants all three to scan for vulnerabilities and asks whether any of them is left out. None is. Anthropic's changelog entry of Jul 22, 2026 states that the Claude Security plugin, which finds and verifies vulnerabilities and drafts patches, is in beta for all Claude Code users. It names three places where it runs: the terminal, the VS Code extension and the desktop app. Each engineer can therefore keep the setup they already have. The lead should keep in mind that the plugin carries a beta label.